**Briefing: secondary endpoints and multiplicity in the NIH/FDA protocol template**

**Document.** FDA-Clinical-Protocol-Template.md is an asset of the clinical-trial-protocol skill in Anthropic's anthropics/healthcare GitHub repository. It is a suggested format for NIH-funded Phase 2 and 3 trials conducted under an FDA Investigational New Drug (IND) or Investigational Device Exemption (IDE) application.

**Where secondary endpoints are recorded.** Section 3, Objectives and Endpoints, uses a table whose columns are Objectives, Endpoints, and Justification for Endpoints. Secondary is the middle tier, between Primary and Tertiary/Exploratory. As in the other two tiers, the justification column calls for a brief explanation of why the endpoints were chosen.

**What they are for.** The template defines secondary objectives as goals that will provide further information on the use of the intervention. Secondary endpoints should be clearly specified and may relate to efficacy, to safety, or to both. They can play either of two roles: providing supportive information about the intervention's effect on the primary endpoint, or demonstrating additional effects on the disease or condition.

**How many to list.** The recommendation is a short list, and the reason given is statistical. Primary and secondary endpoints should be adjusted for multiplicity, and once an appropriate correction is applied, the chance of demonstrating an effect on any secondary endpoint becomes increasingly small as the number of endpoints increases.

**What happens to unlisted endpoints.** A note below the table states that endpoints not listed in an alpha conserving plan will be considered exploratory. The template also says that if a claim is sought for the secondary endpoints, the statistical plan for multiplicity adjustment should be aligned with those objectives.